**We run a supervisor agent that hands work to sub-agents. Is anyone in the Model Context Protocol community studying that kind of setup?**

The MCP Agents Interest Group is. Evaluating agent-backed MCP use cases is in its scope, and its charter names supervisor/sub-agent patterns alongside agent-as-tool and remote-agent patterns. The purpose of that evaluation is to determine whether an Agents Extension is needed to complement Tasks, the MCP feature owned by the Tasks and Events Working Group. The charter treats the Agents Extension as an open question and lists the evaluation as In Progress. Your internal orchestration choices are outside the group's scope, because it concentrates on behavior at MCP interoperability boundaries.